**Local MCP servers: when running locally is justified**

A local Model Context Protocol (MCP) server is a process launched on your own laptop or workstation under your user account. Running one that way makes sense only when the server needs something from the machine itself, for example reading your working tree, driving a local tool, or reaching hardware. A server whose whole job is to wrap a remote API has no such need. It gains nothing from living on your laptop, yet you still take on every risk that comes with running third-party code locally. Some capabilities exist only as a local process, and those are legitimate exceptions.